Dr. Banerjee directs research at a hospital network. Her team is designing a trial and keeps debating which patients to enroll, how to group them, and which measurements might predict who responds to treatment.

Healthcare organizations can turn to the ToolUniverse integration for Claude for this work. It can power precision medicine initiatives, support clinical trial design and optimization with patient selection, and facilitate pharmacogenomics research. It can also improve patient stratification strategies and help extract prognostic and predictive biomarkers from multimodal healthcare datasets. Resources in its library of 600+ vetted scientific tools include ClinicalTrials.gov, ClinVar, and FDA databases.

Her researchers install the ToolUniverse desktop extension from inside the Claude Desktop App. ToolUniverse is solely an integration platform and bears no responsibility for the accuracy, completeness, or continued availability of these third-party resources.